# Memo: why the axt-verify release should not stay frozen

**To:** owners of the tool-pinning policy
**About:** `axt-verify`, Anthropic's open-source Go verifier for the Access Transparency transparency log (beta)

Freezing `axt-verify` at one release carries a specific risk. The log stores each event as a leaf whose first byte is a version, and a release rebuilds only the versions defined when it shipped. Every release handles `0x01`. Only `v0.2.0` and later handle `0x02`.

The log may begin writing a new version at any moment after a release that rebuilds it is published. From then on, an older release exits with status `1` and reports each event with a new-version leaf as a verification failure, including events that have none of the version's optional fields. Leaves of versions it does rebuild keep verifying.

Upgrading ahead of the switch costs nothing, since newer releases still rebuild earlier versions. The proposed policy is to install such a release as soon as it is published:

```bash
axt-verify version
cp org.state org.state.before-upgrade
go install github.com/anthropics/axt-verify/cmd/axt-verify@latest
```

The `--org` value, the `--state` file and the schedule stay as they are. If failures have already appeared, the new release clears them on that same state file, and the append-only check resumes where the last run ended.

The copy is the rollback path and must be made before the newer release first runs. An earlier release given a state file saved by a newer one reports every event that was waiting for a checkpoint as a failure, so it gets the copy instead.

Any verifier we maintain ourselves needs the new version's fields and the rule for which entries to rebuild before the log switches.